**Q: My hunch is that a few real before-and-after stories will convince our leadership about agentic coding better than a dashboard will. Does Anthropic back that up?**

It does, with a qualifier. Anthropic's article "How to scale agentic coding across your engineering organization" says that sometimes the most persuasive measure is the simplest one: concrete examples of tasks that now take a fraction of their previous time. In the article's words, when you can point to specific, meaningful efficiency gains, "the value becomes self-evident." The word "sometimes" matters, because the same article also describes teams tracking indicators such as task completion time and developer satisfaction.